A team lead is tired of watching people rediscover last month's root cause because nobody wrote it down. Anthropic's Continuous Integration team keeps that knowledge in lessons.md, a markdown file used by its on-call agent built on Claude Tag. Engineer Sachin Malhotra described it on August 18, 2026 as a running log of every incident the team has resolved. For each one it records what happened, the root cause, the fix and the gotcha worth remembering. Claude appends to the file on its own, automatically. The log also guides troubleshooting: every new investigation starts by reading lessons.md, so Claude's first hypothesis starts from what has happened recently. Malhotra counts this log of lessons learned as part of a self-improvement loop.